`tool_addition` and `tool_removal` blocks are how a `role: "system"` message changes Claude's available tools between turns. These mid-conversation tool changes are in beta on the Claude Messages API for select models. One position rejects them: directly after a paused `assistant` turn, which is a turn that ends in a server tool result. A system message there may still hold `text` blocks. To change tools, resume the paused turn first and put the change in the next `system` message.